A script can create `Anthropic()` with empty parentheses and still have an API key, because the Anthropic Python SDK looks in the environment for one. A suggested place to define it is a `.env` file used with the python-dotenv package, which keeps the secret out of source control. The variable that the client reads by default is `ANTHROPIC_API_KEY`, and that makes passing `api_key=os.environ.get("ANTHROPIC_API_KEY")` unnecessary.

```bash
# .env
ANTHROPIC_API_KEY="my-anthropic-api-key"
```